For a week, a technical writer had been getting insulting replies from the same account on her documentation pull requests in anthropics/claude-code-action. She wanted someone in charge to know, yet she did not want to make the complaint in a public thread.

The Code of Conduct for Anthropic's Claude Code Action gives an email address for this. Abusive, harassing or otherwise unacceptable behavior may be reported to the community leaders responsible for enforcement at claude-code-action-coc@anthropic.com. The code states that all complaints will be reviewed and investigated promptly and fairly. Her worry about exposure is addressed as well, because all community leaders are obligated to respect the privacy and security of the reporter of any incident.